A CallToolResult, the Model Context Protocol (MCP) message that carries a tool's results, is not the end of the flow in an application that uses Claude. The application's server sends those tool results back to Claude. Claude formulates a final answer using the data, for example GitHub repository data, and the application's server delivers Claude's response to the user.